`WebFetchTool20260309` is one of four web fetch tool versions in the `MessageCountTokensTool` union of the Claude Messages API, alongside `WebFetchTool20250910`, `WebFetchTool20260209` and `WebFetchTool20260318`. Anthropic's API reference describes it as "Web fetch tool with use_cache parameter for bypassing cached content." The `use_cache` parameter is therefore its control for skipping content that has been cached.